**What `retrieve_metadata` does and does not return**

`retrieve_metadata` gives back the metadata of one file stored through the Claude Files API. The SDK method corresponds to the GetFile operation:

```
GET /v1/files/{file_id}
```

It is not the way to obtain the file's content. That job belongs to a separate operation, DownloadFile, which lives at `/v1/files/{file_id}/content`. Both operations are out of beta along with the rest of the Files API and need no beta header.